**Requests are flexible, responses are regular**

In the Claude Messages API, the sender of a request has options that the format of a response does not. This Python SDK call shows two of them:

```python
message = anthropic.Anthropic().messages.create(
    model="claude-opus-5-6",
    max_tokens=1024,
    messages=[
        {"role": "user", "content": "Hello, Claude"},
        {"role": "assistant", "content": "Hello!"},
        {"role": "user", "content": "Can you describe LLMs to me?"},
    ],
)
```

The first option is shape. Each `content` value here is a string, though an array of blocks would also be valid in a request. The second is authorship. The middle turn was typed by the developer, and earlier `assistant` messages need not come from Claude. The last position in `messages` is the exception, because it falls under the rules for prefilling, where Claude continues an `assistant` message that the developer placed at the end.

The reply has a regular layout. Its `content` is an array of blocks, in a sample run a single `text` block beginning "Sure, I'd be happy to provide...". Around it sit `id` (`msg_018gCsTGsXkYJVqYPxTgDHBU` in that run), `type` set to `"message"`, `role` set to `"assistant"`, and `model`. The fields `stop_reason` and `stop_sequence` held `"end_turn"` and `null`, and `usage` reported 30 `input_tokens` and 309 `output_tokens`.

Freedom of authorship does not extend to rewriting a real reply. When a response's `content` is sent back as an `assistant` message, it stays unchanged. The array can contain `thinking` and `tool_use` blocks as well as text, and during tool use those blocks must go back as they came. Collapsing the array into a string would be valid in shape, yet it would discard them.